Wei has a working token check and a working set of tools for a warehouse MCP server, but can't see how to join them so that every call passes the check first.

The MCP TypeScript SDK example for protocol version 2026-07-28 wires them on one Express route. `createMcpHandler` from `@modelcontextprotocol/server` takes a function returning a new `McpServer`, and `toNodeHandler` from `@modelcontextprotocol/node` wraps the result:

```typescript
function createServer() {
  const server = new McpServer({ name: "math", version: "1.0.0" });
  server.registerTool(
    "add",
    {
      description: "Add two numbers together",
      inputSchema: z.object({ a: z.number(), b: z.number() }),
    },
    async ({ a, b }) => ({
      content: [{ type: "text", text: String(a + b) }],
    }),
  );
  return server;
}

const handler = toNodeHandler(createMcpHandler(createServer));
app.all("/mcp", requireAuth, (req, res) => void handler(req, res, req.body));
```

`requireAuth` is the middleware returned by `requireBearerAuth`, placed ahead of the handler. Wei registers his own tools inside `createServer` with `registerTool`.